**What exactly does `allowed_tools=["Read", "Grep"]` do in the Python Agent SDK? Every read goes through?**

Almost every one. In the Claude Agent SDK, this setting creates allow rules that auto-approve calls to the `Read` and `Grep` tools:

```python
allowed_tools=["Read", "Grep"]
```

Reads from network paths are the exception. No allow rule approves a file-reading tool's read from a network path, so listing `Read` and `Grep` doesn't cover those calls. If a read still reaches your `canUseTool` callback, the function that decides calls needing approval, even though you allowed the tool, check whether its target is a network path.